**Gating a refund tool that a managed agent can call**

A custom tool that issues refunds in Claude Managed Agents might warrant a check on every call. From December 9, 2026, you could approve each call personally with `always_ask`, or leave the check to the server with `auto`. Your application then runs the allowed calls and no others. A custom tool given neither value appeared in API responses as `always_allow`, a change that called for updating the `ant` CLI ahead of the next `ant apply`. These values are the custom tool's permission policy.